Dispatchers at a courier company get route notes written by Claude. The Go backend gives each call a deadline, but one slow attempt sometimes uses up all of it, leaving no time for a second try. The developer had expected the clock to reset with each retry.

In the Anthropic Go SDK, a context timeout spans the entire request, retries included, and it never starts over. A separate option, `option.WithRequestTimeout()`, limits each try. Using both gives an overall deadline and a per-retry one:

```go
ctx, cancel := context.WithTimeout(context.Background(), 5*time.Minute)
defer cancel()

message, err := client.Messages.New(
	ctx,
	anthropic.MessageNewParams{
		MaxTokens: 1024,
		Messages: []anthropic.MessageParam{
			anthropic.NewUserMessage(anthropic.NewTextBlock("Write a note for the harbor route.")),
		},
		Model: anthropic.ModelClaudeOpus5_6,
	},
	option.WithRequestTimeout(20*time.Second),
)
```

Here each attempt against the Claude API gets 20 seconds, while all attempts together must finish within 5 minutes.